# Triage queue: five network requests for a Claude Tag administrator

Teams send tickets asking to change what Claude can reach. The main tool for answering them is the domain entry: a rule in a Claude Tag Bundle that names hosts and carries an action of `allow` or `block`. Entries are managed through the Claude Tag API, a beta for Claude Enterprise organizations only.

**Ticket 1: "Claude should read our public status API."** The service asks for no credential, which is the case that an allow entry is made for. Add one for the host.

**Ticket 2: "Claude should call a billing service that requires a key."** Add a credential instead. A request that a credential matches needs no domain entry, so the ticket ends there.

**Ticket 3: "Open every subdomain of our docs site, but only certain paths."** Both parts belong in the entry's `match` object. A wildcard host in `hosts` covers subdomains, and `path_patterns` restricts the paths. The same object also holds `ports`, `methods`, and `condition`.

**Ticket 4: "Stop Claude's requests to `uploads.example.com`."** Create an entry with `match={"hosts": ["uploads.example.com"]}` and `action={"type": "block"}` in the Python SDK. Without further fields, it matches all ports, methods, and paths. Tell the requester about the gap: a block entry doesn't stop every route to the host, and opening a page with Claude's fetch tool is one such route. Review the requests that domain entries don't cover before promising anything.

**Ticket 5: "Block just the upload path and leave the rest of the host open."** Raise the risk before agreeing. A block that covers only part of a host is less dependable, and it can break some tools.

A third use of entries produces no change at all: reading them to audit which hosts a Bundle allows or blocks.